**Where the message format goes: `output_config`, not `output_format`**

Ruby code written against the structured outputs beta may send the message format in `output_format`. With release 1.17.0 on 2026-01-29, the Anthropic Ruby SDK moved that format into `output_config` and brought Structured Outputs to the Messages API. The beta itself had been supported since 2025-11-14, the date of anthropic-sdk-ruby 1.15.0, roughly eleven weeks before the migration.